Cmd+D (Ctrl+D on Windows) duplicates the selected artboard or layer in Claude Design. Delete or Backspace deletes the selected artboard or layer, and Cmd+Z (Ctrl+Z on Windows) undoes. The editor sends screen readers a short confirmation of each duplicate, delete, and undo. Redo is Cmd+Shift+Z on Mac and Ctrl+Shift+Z on Windows. An artboard is the part of the canvas that holds layers, such as text, shapes, and images.